An equity researcher has months of Claude for Office conversations on her laptop and asks whether IT's planned cleanup will erase them. If IT uses the `clear-addin-cache` scripts from Anthropic's claude-for-msft-365-install plugin, it won't. The plugin's `debug` command states that neither script can touch user data. Chat history, skills, MCP registrations and memory are stored by the WebView, keyed by the origin the add-in is served from and not by add-in ID, while the scripts work only by ID.

On macOS the data sits in `Data/Library/WebKit/WebsiteData`, a different subtree from the manifests in `Data/Documents/wef`. On Windows the clear script only ever writes to `HKCU` in the registry, never to disk. Clearing a sideloaded manifest by ID is therefore safe on a machine whose history matters.